Kwame is tidying his Claude account and spots a test project he shelved months ago, with nothing in it worth keeping. He opens it, looks through the menu for a way to get rid of it, and finds no delete option. He suspects a glitch and reloads the page twice.

Nothing is broken. An archived Claude project can't be deleted, and the option shows up only after the project is unarchived. In the archived projects tab on the Projects page, he clicks the project's three dots ("..." button) and selects "Unarchive." With the project active again, he clicks its three dots on the Projects page, selects "Delete," and confirms with "Yes, delete" in the pop-up.